A translation agency runs two jobs that receive Claude's output piece by piece. An editor screen displays the draft and later needs the complete message. A relay process just passes each piece along to another system and never looks at the whole. The developer wonders whether both should use the same call.

The Anthropic TypeScript SDK offers two ways to stream a message, and each job suits a different one. `client.messages.stream(...)` comes with helpers, including event handlers and accumulation, which fits the editor screen. `client.messages.create({ ..., stream: true })` returns only an async iterable of the stream's events. It builds no final message object and therefore uses less memory, which fits the relay.

```typescript
const client = new Anthropic();

const stream = await client.messages.create({
  max_tokens: 1024,
  messages: [{ role: "user", content: "Translate to French: Good morning" }],
  model: "claude-opus-5-6",
  stream: true
});
for await (const messageStreamEvent of stream) {
  console.log(messageStreamEvent.type);
}
```